A data scientist wrote her project guidance the way she writes lab notes: three long paragraphs that mix plotting preferences, folder locations and test commands. She wants the assistant to follow it more dependably without deleting anything.

In Claude Code, this guidance lives in CLAUDE.md, a markdown file of persistent instructions read at the start of every session. The recommended structure is to group related instructions under markdown headers and bullets, since organized sections are easier for Claude to follow than dense paragraphs. She can keep the same content and reshape it:

```text
# Testing
- Run `npm test` before committing

# Layout
- API handlers live in `src/api/handlers/`

# Style
- Use 2-space indentation
```

Each topic now has its own header, with one instruction per bullet beneath it.